# Do and don't: Kubernetes preparation for self-hosted Claude Managed Agents 0.20.0

These rules cover the work before the maintenance window on a Kubernetes deployment. Such a deployment is configured by one server values file, `cma-server-values.yaml`, and by sandbox values files such as `cma-values.yaml`.

**Do copy every values file** into the top directory of the extracted new archive, and add this line at the top level of each copy:

```yaml
release: 0.20.0
```

**Don't stop at the server file.** The sandbox values files need the line too. Without it, `helm upgrade` fails.

**Do build and push images from the new archive**, and tag them with that archive's release number.

**Don't leave old image pins in place.** Search the copies for `image.tag`, `image.reference` and `image.references`, and point any that are set to the new images. If they still name the old images, those images keep running, even when Helm reports success.

**Don't delete the previous sandbox image from your registry.** Some existing sessions go on using it.

**Do match `pg_dump` to the database server's major version** (16 or later), since a restore can fail otherwise. Confirm that it connects. The default install holds the password in the `cma-server-db` Secret.

**Do check whether your deployment counts as customized.** Any one of these four adds the customized-deployment steps from Anthropic's upgrade guide:

- the egress gateway
- a sandbox image of your own
- the Files API
- a separate database role for migrations

Docker Compose deployments have a shorter list: agent identity, or a separate database role for migrations.